# Exercise: predict what each IAM wildcard matches

These four problems concern IAM policies for Claude Platform on AWS, whose actions share the service prefix `aws-external-anthropic`. Each gives a pattern and asks which actions it reaches.

**1. A statement denies `aws-external-anthropic:*File`. Can the principal list files? Can it update a user profile?**

The statement does not stop listing, because `ListFiles` ends in "files" and the pattern misses it. It does stop the profile update. IAM compares action names without regard to case, and "Profile" ends in "file", so `CreateUserProfile`, `GetUserProfile`, `UpdateUserProfile`, and `DeleteUserProfile` are caught along with `CreateFile`, `GetFile`, and `DeleteFile`. A rule meant only for the Files API should spell out `CreateFile`, `GetFile`, `ListFiles`, and `DeleteFile`.

**2. A statement denies `Delete*`. Is archiving a workspace blocked?**

It is not. Workspaces can be archived but not hard deleted, and `ArchiveWorkspace` falls outside `Delete*`. Blocking all writes under `/v1/organizations/workspaces` means denying `CreateWorkspace`, `UpdateWorkspace`, and `ArchiveWorkspace`.

**3. A statement denies `Create*`, `Update*`, and `Delete*`. Which encryption key write actions escape?**

`RegisterKey` and `DisableKey` escape, since none of the three patterns matches them. These actions add and remove registrations of customer-managed encryption keys. The complete denial for `/v1/organizations/external_keys` names `RegisterKey`, `UpdateKey`, and `DisableKey`.

**4. A statement denies `Get*` and `List*`. Does it shut off the Safety Cases API?**

It does not. That API, used to review messages flagged by automated safety monitoring, has actions that `Get*` and `List*` never match, whether the statement is a `Deny` or an `Allow`. Among managed policies, only `AnthropicFullAccess` contains them.